A systems administrator at a newspaper notices that a workspace was attached to the wrong identity federation rule in the paper's Claude API organization. He wants to detach that one workspace and keep the rule.

Remove Federation Rule Workspace does this. It is one of the Claude API's Federation endpoints for workload identity federation (WIF), and its path carries two IDs, the rule's and the workspace's:

```
DELETE /v1/organizations/federation_rules/{federation_rule_id}/workspaces/{workspace_id}
```

This is the only Federation endpoint that uses the `DELETE` method. All the others use `GET` or `POST`, including the archive operations for federation issuers and federation rules, which are `POST` requests. To make the call he needs an OAuth access token with the `org:admin` scope, obtained from `ant auth login --scope org:admin` or a workload identity federation rule. An Admin API key is not accepted.